Upkeep rules in the recommended memory prompt for Claude Fable 5 govern what stays out of the notes that the model keeps between runs, and what gets changed or removed. They cover three cases: information recorded elsewhere, repeated lessons, and lessons found to be false. The wording is:

```text
Don't save what the repo or chat history already records; update an existing note rather than creating a duplicate; delete notes that turn out to be wrong.
```